**Handoff README: dependencies of the docs-linting bot**

Maya is taking over this bot from Owen. It checks our Markdown files for broken formatting, using Claude Managed Agents on the Claude API. The notes below record what the bot depends on.

**Beta access.** The bot relies on the agent toolset, the built-in tools that Claude runs autonomously, and mostly on `glob`, `grep` and `edit`. The toolset requires this beta header:

```
managed-agents-2026-04-01
```

Headers of this kind open up experimental features and new model capabilities that are not yet part of the standard API.

**API surface.** Managed Agents data-handling terms cover `/v1/agents`, `/v1/sessions` and `/v1/environments`. If someone asks which terms govern the bot, those three paths are the ones to cite.

**The terms themselves.**

| Term | Status | Exception |
| --- | --- | --- |
| HIPAA | Not eligible | None; applies to all Managed Agents sub-features |
| Zero data retention (ZDR) | Not eligible | Self-hosted Managed Agents under Legacy ZDR |

The HIPAA row includes the toolset, because the toolset is one of those sub-features. An agent restricted to file tools has the same status as an agent with everything enabled. The ZDR exception does not describe this bot, which is not self-hosted.

**Housekeeping.** Each lint run opens a session. A session is a stateful resource whose transcript stays in place until we delete it, which makes deletion our job. Owen has been clearing old transcripts on the first Monday of the month, after checking that nobody needs them to debug a bad edit. Maya can keep that schedule or pick another.